**Q: How do spend limits work on Claude Enterprise? On Console we capped by workspace.**

Claude Enterprise uses three cascading levels, and the Primary Owner or an Owner sets each of them:

1. **Organization:** the maximum monthly spend across all seats and usage.
2. **Group:** a limit for an RBAC (role-based access control) group, set under the "By group" tab.
3. **Individual:** a limit for one team member, set in the Spending defaults section under the "By member" tab.

Because the limits cascade, a user can never exceed the organization limits. Claude Console is structured differently: it offers organization and workspace limits, plus per-developer limits in Claude Code workspaces.